Back from a long holiday, Claire opens Claude Code in VS Code and finds her session list much shorter. The conversations about her thesis data scripts seem to be gone, and she considers rebuilding them from memory.

She should look in the Archived sessions group first, because the VS Code extension archives inactive sessions automatically. Claude Code 2.1.277 (September 18, 2026) made this easier to notice and to reverse. It added a one-time notice that appears when inactive sessions are archived automatically, and it put an "Unarchive all" action on the Archived sessions group.

Since the notice is shown one time, Claire may have dismissed it earlier and should not expect a reminder on each occasion. To restore her list, she finds the Archived sessions group and chooses "Unarchive all".